**Who self-serve HIPAA configuration for Claude helps**

Self-serve HIPAA configuration for Claude lets three kinds of organizations begin without waiting on a separate process, according to Anthropic: healthcare providers, health plans, and data processors. An eligible admin at such an organization handles the setup in one flow, which is available in Claude Enterprise and on the Claude Platform (API).